**Q: My wrapper around the Claude Messages API retries every 503 automatically. A colleague says that's wrong for some authorization errors. Is she right?**

She is. Two authorization codes on `POST /v1/messages` share HTTP 503 but call for opposite handling.

`authorization_check_inconclusive` means a required authorization check could not be completed for the request, and retrying will not help. Stop retrying and contact Anthropic support.

`authorization_check_unavailable` means one of your organization's approvals from Anthropic could not be read at that moment, so nothing was done. This one should be retried, after the `Retry-After` delay if the response gives one.

Have the wrapper branch on `error.details.error_code` in the response body, because the status code can't distinguish the two.